A response that takes longer and consumes more tokens, with no error message, is what a developer may see after replaying another account's conversation through the Messages API. If the two accounts aren't linked, Claude Haiku 5.5, Claude Sonnet 5.5, Claude Fable 5.2, and Claude Mythos 5.2 proceed without the earlier thinking blocks, because the API drops that encrypted reasoning. The effect resembles a compaction. It comes from the rule that thinking is readable only by the account that created it or a linked one.